Receiving raw video at the 720P resolution setting in a headless Zoom bot takes three calls on or around a renderer object:

```cpp
IZoomSDKRenderer* video_renderer;
createRenderer(&video_renderer, new MyVideoDelegate());
video_renderer->setRawDataResolution(ZoomSDKResolution_720P);
video_renderer->subscribe(user_id, RAW_DATA_TYPE_VIDEO);
```

Raw audio needs less setup, since an audio delegate is handed straight to the audio helper:

```cpp
GetAudioRawdataHelper()->subscribe(new MyAudioDelegate());
```

Each subscription is made after `StartRawRecording()` has been called. The pattern appears in the quick start of the `meeting-sdk/linux` skill, which the partner-built Zoom plugin in anthropics/knowledge-work-plugins provides for the Zoom Meeting SDK for Linux.